**Followed the README in the Zoom iOS Meeting SDK package and landed on general docs. Where's the iOS material?**

The iOS platform docs live at `/meeting-sdk/ios/`. What you ran into is a known mismatch: the package's `README.md` points to the generic Meeting SDK docs root, not to the iOS pages.

This observation comes from the Zoom plugin, a partner-built Claude plugin for Zoom integrations in Anthropic's knowledge-work-plugins repository. Its iOS Meeting SDK versioning reference lists the mismatch under "Contradiction/Drift Notes," where it records gaps it found in the package's own files. The local SDK package that the reference observed was `v6.7.5.33005`, and its docs baseline was the iOS Meeting SDK docs tree captured at the time of its crawl.